Suppose a company reaches Claude solely through a cloud platform and wants to offer sign-in with Claude. It has to set up a separate organization on the first-party Claude API, at `api.anthropic.com`, for that purpose. Having a claude.ai organization doesn't meet the requirement either. The OAuth app behind the beta feature for signing in with Claude lives in a Claude Console organization, and creating it takes the Admin role in that organization.